**Anthropic-managed seat tiers when the balance runs out**

Anthropic-managed seat tiers in Claude for government keep working when the billing account's balance runs out and requests are refused. The billing account is the funding pool that usage on self-managed seat tiers draws from directly. Since people on Anthropic-managed tiers are able to continue, moving a person to one of those tiers gets that person working again.